After her Claude account was suspended, the owner of a small bakery wondered who at Anthropic would actually look at her case. She used Claude to plan menus and draft supplier emails, and she wanted someone to examine why access had been cut off.

That job belongs to Anthropic's Safeguards team. When a user appeals the suspension or termination of a Claude account, the Safeguards team is the group that can further investigate why the account was disabled.

The route to that team is the appeal form. The baker goes to claude.ai, logs in with the suspended account, and completes the form. She must be logged in to reach it, and the account to use is the banned one. The appeal is meant for cases where the user feels the suspension or termination was wrong.